A radio station's script assistant disables its Send button while a reply is being written and re-enables it once the finished message shows up. Now and then a turn fails midway, and the producer is left with half a sentence and a dead button. The developer has patched this with a timeout.

With Claude Managed Agents live previews (incremental text requested via `event_deltas[]`), the buffered `agent.message` normally ends the preview, but an errored or interrupted turn may never deliver it. `span.model_request_end`, the event marking the end of model inference, still arrives in those cases. It is the cue to close any preview not yet reconciled with a buffered message. In Python, over parsed events:

```python
if ev["type"] == "span.model_request_end":
    open_previews.clear()
```

The partial text should never be treated as a final answer.